**Does prompt caching work on search result blocks?**

*I figured caching and citations couldn't be combined on a Claude API `search_result` block. Our chatbot includes the same product handbook in each call, and we need the citations.*

They combine fine. `cache_control` goes directly on the `search_result` block, as a sibling of `citations`:

```json
{
  "type": "search_result",
  "source": "https://docs.company.com/handbook",
  "title": "Product Handbook",
  "content": [{ "type": "text", "text": "..." }],
  "citations": { "enabled": true },
  "cache_control": { "type": "ephemeral" }
}
```

With `"type": "ephemeral"` set, the block is cached for reuse across requests, so repeated calls cost less and return faster. The usual prompt caching rules still govern it, including the minimum cacheable length, so check those requirements before counting on savings for short content.